A pull request titled "Trim prompt, faster replies" lands in the repository of a bike-shop parts finder that calls the Claude API. It removes repeated instructions and looks harmless. The author wants to merge it and announce a speedup.

Tidying a prompt is treated like any other latency change: it is a proposal until two things are shown on this workload. The project's eval, its test of answer quality, must show that quality held, and a measurement must show that the wait fell. The old and new prompts should be timed within one run, on the same tasks and from the same client, because latency varies with traffic load and time of day. A difference inside the noise is reported as "can't tell". If the shop has no eval, timings carry the label "quality not checked", and `/claude-api build-eval` is the subcommand for building one.